A crossword-generator studio is adding a second storage bucket, and an engineer carried over the `RoleDigest` value from the first deploy command. The test fails with "Anthropic could not assume the verify role", and he is tempted to rerun things until it passes.

The setup is Amazon S3 customer-owned storage for Enterprise Frontier Safeguards (EFS, beta), deployed with CloudFormation. He opens the stack whose deploy succeeded and reads **Created time** on **Stack info** and `BucketName` on **Outputs**. The stack is older than his first deploy for this bucket, which leaves two cases.

If `BucketName` shows another bucket, he leaves that stack alone and runs the **Connect storage** dialog's command for this bucket. If it shows this bucket, his deploy changed another bucket's stack. He then runs nothing more and contacts his Anthropic account team at once.